A detection engineer, Tomás, is building a dashboard tile showing how his company's security sensor install went in Claude Desktop's virtual machine (VM). He wants to know how many record types to handle and why one laptop shows an identical error every morning.

Claude Desktop has exactly two EDR (endpoint detection and response) install events and sends at most one record to the OpenTelemetry collector per VM start:

- `lam_vm_edr_extension_install_completed`, severity `info`, is sent when the VM reports that the package's `install.sh` exited with code 0 and Claude Desktop accepts the report.
- `lam_vm_edr_extension_install_failed`, severity `error`, is sent when the run ended any other way.

Tomás's tile therefore needs only these two names. The repeating morning error is expected when nothing has been fixed: a failure cause that lasts is reported again at every start.